**I inherited several Anthropic organizations, one of which serves EFS to our customers. How do I learn where Access Transparency is active?**

Ask your Anthropic account team. They can tell you which of your organizations and workspaces have Access Transparency, the feature that records Anthropic personnel access to the data it covers.

Don't expect a single rule to explain all of them. When a company offers Enterprise Frontier Safeguards (EFS, in beta) to its customers, different Access Transparency rules apply, but only in the organization that carries the customers' traffic. Your other organizations follow the ordinary workspace-by-workspace triggers for their platform. This arrangement holds for Claude Platform, Claude Models on Google Cloud (Anthropic managed) and Claude Platform on AWS.